Over a weekend, the developer of a sheet-music practice app for iOS 27 tracks a glitch into the Swift library that connects the app to Claude. He writes a small fix on a fork and wonders how to get it to Anthropic.

The library is Claude for Foundation Models, the beta package that offers Claude as a server-side model in Apple's Foundation Models framework. Its code is public under Apache 2.0, but external pull requests are not being accepted during the beta period, so submitting the fork's change for merging is not the route.

Bug reports are welcome, and they go through GitHub issues. The developer opens the issue tracker at https://github.com/anthropics/ClaudeForFoundationModels and describes the glitch there. The package targets the server-side language model API introduced in the OS 27 betas, and APIs might change during the beta.